A support team's ticketing server exposes dozens of tools, and the administrator wants agents to have just two of them without listing all the rest.

In Claude Desktop on 3P, she handles this in the `toolPolicy` of the server's `managedMcpServers` entry, the key that pushes MCP servers to users. Tool names there can use `*`, like `read_*`. To block by default, she combines `"*": "blocked"` with exact `allow` names, here two tools of her own server:

```json
"toolPolicy": {
  "*": "blocked",
  "search_tickets": "allow",
  "add_note": "allow"
}
```

This works because, in third-party mode, an exact name takes priority on servers the app connects to. The exception is a `blocked` name like `delete_*`, which an exact name does not override. Otherwise the strictest policy applies.